**Decision guide: loop, dynamic workflow or Claude Tag?**

The Ramp episode of Office Hours with Boris Cherny reports that humans now start fewer of Ramp's agent sessions than automations do. In the same conversation Cherny, who created Claude Code at Anthropic, explained how he sorts his own work among several mechanisms. These questions follow his distinctions.

**Is the work repetitive?** Use a loop. Cherny's example is a loop that babysits his pull requests, repairs CI failures and rebases without his help.

**Does every engineer do the task every day?** It may fit a loop or a routine. Cherny pictures a group of engineers at work and a horizontal slice cut across all of them. Code review, PR babysitting and responding to feedback fall into that slice. He said his team has dozens of these, and he has a daily routine that deletes dead code.

**Are the steps unknown at the outset?** Use a dynamic workflow, in which Claude orchestrates subagents. Cherny uses these for things like system optimization, "where you don't necessarily know what the next optimization is."

**Is it one piece of work carried from start to finish?** That is the vertical slice, and for Cherny's team it means Claude Tag. When he has Tag ship an experiment, it creates the experiment, lands the pull request and sets itself a reminder through a routine. It checks in the following day to make sure exposures are balanced, cranks up the exposure, and perhaps two weeks or so later opens a second PR to ship a variant. Cherny said he asked for the work at the beginning and stamped the pull request, and "the rest was just Claude."